**Q: New to the Claude API and building my first agent. Which model do I start with? Should I be tweaking settings right away?**

For most agent workloads, begin with the newest Claude Opus model and leave effort at that model's default. Effort is the per-request setting that trades cost against intelligence on a single model, and you don't need to change it for the first run. With Claude Opus 5.5, for example, the default effort is `medium`.

Treat that setup as a starting point to be tested. Measure it on your own workload, recording both the success rate and the cost per completed task (spend divided by tasks that succeeded). Those numbers give you a baseline for judging any other model or effort level you try.